Calling Claude in Amazon Bedrock (`bedrock-mantle`) from Go means checking an error at client creation, since the constructor returns one beside the client. The region goes in `AWSRegion`, messages are sent with `client.Messages.New`, and the constructor is `bedrock.NewMantleClient`:

```go
client, err := bedrock.NewMantleClient(context.Background(), bedrock.MantleClientConfig{AWSRegion: "us-east-1"})
if err != nil {
	panic(err)
}

message, err := client.Messages.New(context.Background(), anthropic.MessageNewParams{
	Model:     "anthropic.claude-opus-5-5",
	MaxTokens: 1024,
	Messages: []anthropic.MessageParam{
		anthropic.NewUserMessage(anthropic.NewTextBlock("Hello, Claude")),
	},
})
```

C# spells the region property `AwsRegion` and sends with `client.Messages.Create(...)`. Its client, from `Anthropic.Bedrock`, is built as `new AnthropicBedrockMantleClient(new() { AwsRegion = "us-east-1" })`.